**I mostly review other people's docs rather than write them. I see `cr-create` and `cr-review` in the GitBook plugin for Claude, and I can't tell which one I want. How do they differ?**

You want `cr-review`. That skill reviews GitBook change requests from the agent, using the GitBook MCP server. The two skills are designed as a pair that works over the same operations from opposite roles. `cr-create` is the authoring side, where a change request is created, content is pushed and reviewers are requested. `cr-review` is its reviewer-side companion.